After a key rotation, a construction company's plugin sync job starts failing. Monday's log shows `401`. Once the secret is corrected, the reads pass but the uploads show `403`.

The two statuses mean different things in the Plugins API for Claude Enterprise organizations, which requires an Enterprise Admin API key. A `401` says that the `x-api-key` header is missing or that the key is not recognized. A `403` says that the key lacks the required scope. `GET` endpoints accept `read:plugins`, while `POST` and `DELETE` endpoints accept `write:plugins`, so the new key's scopes are the first thing to check.

A `403` also appears when the request targets a member's plugin or personal marketplace and tries to upload to it, change its served version, or set its default. Deleting a member's plugin is allowed.